**How to build a checklist page in the small-business plugin's house style**

These steps follow `artifact-style.md`, the shared style file in Anthropic's small-business plugin, for a page that tracks a close process or an onboarding step list.

1. **Start from the reference build.** The plugin's `shared` directory holds `reference/artifact-example.html`, a complete working page that uses every house-style component and is meant for copying structure directly.

2. **Check what the publishing surface supplies.** The example is a standalone file with a full doctype/head/body skeleton so that it opens in a browser. If the surface wraps content in its own document skeleton, as the Artifact tool does, take only the styles and the body content. Leave the doctype, html, head and body tags behind.

3. **Add the "checklist with progress" component.** It is a `div` with class `checklist`, a progress paragraph, and one `label` per step. Each label wraps a disabled checkbox, and finished steps are also marked `checked`.

```html
<div class="checklist">
  <p class="checklist-progress">3 of 9 done</p>
  <label><input type="checkbox" checked disabled> Bank feed reconciled</label>
  <label><input type="checkbox" disabled> Payroll posted</label>
</div>
```

4. **Derive the count from the items.** A line such as "3 of 9 done" is never typed by hand. Working it out from the list means it can't drift out of sync with the steps.

5. **Close with the standard footer.** All artifacts end the same way, with a quiet, small line in `--text-xs` size and `--line` color. It reads "Generated by", then the name in bold, then "— Small Business".

```html
<footer class="page-footer">Generated by <strong>Cash Flow Snapshot</strong> — Small Business</footer>
```